An administrator who tries `s3:DeleteObjectVersion` on a `slab/` object in a customer-owned Amazon S3 bucket for the Enterprise Frontier Safeguards (EFS) beta is refused, and Anthropic's own roles are refused too. The denial covers all people and roles, but the bucket policy places it on `slab/` alone and has nothing comparable for any other prefix. The policy statement responsible is `NobodyHardDeletesSlabVersions`.